**A Claude Desktop setting that belongs in the admin console**

Mei maintains device profiles for an architecture studio. A colleague told her that Claude Desktop can store less of its configuration on each computer, and she has spent an hour looking for the plist or registry entry to add to her profile.

She is looking in the wrong place. The setting is `disableLocalConfigCache`, which Claude Desktop v2.7032.0 (2026-09-22) added. It keeps only the organization ID and restrictions on disk, and it is set in the Claude admin console only.

That makes it different from other keys in the same release, such as `keepAwakeEnabled` and `inferenceIdpOidc`, which shipped with an MDM key name for plist or registry deployment and a JSON form for local-file or bootstrap remote configuration. Mei leaves her device profile alone and sets `disableLocalConfigCache` in the Claude admin console.